**I installed a mod that's supposed to approve Claude Code's tool calls, but I keep seeing prompts. I'm signed in with my Enterprise account. Is something broken?**

That is probably the built-in guard at work. It loads by default when a Team or Enterprise `/login` is the session's credential, and also with managed settings or a `managed-mcp.json` file.

While the guard is loaded, approval from a `tool.check` mod that isn't your organization's leaves prompts in place by default. You're still asked about a call that an ask rule would prompt for, and about one that a `PreToolUse` hook or the `permissions.blockReadsOutsideWorkingDirectories` setting would prompt for. Programmatic approvers are kept as well: if your `--permission-prompt-tool` or Agent SDK `canUseTool` callback would be asked about a call, Claude Code still puts the call to that tool or callback.